**Q: We have no Westlaw hookup. How would the wage-hour-qa skill in Anthropic's employment-legal plugin tell me, and which citations should I distrust most?**

Before answering, the skill has Claude check whether a legal research connector is reachable: Westlaw, CourtListener or a firm-configured research MCP. If none is configured or none returns results, that goes in the **Sources:** line of the reviewer note, not in a standalone banner, and `[model knowledge — verify]` tags stay inline on each citation.

Pinpoint cites (volume, page, subsection) carry the highest fabrication risk, so spot-check those first. The skill says to check cites against Westlaw, CourtListener, the relevant state agency's site or your firm's research tool, and warns that fabricated or misquoted citations in filings or formal advice have resulted in sanctions.